Software that runs on a member's computer and can reach the files and tools there is something an organization may want a say in. In Claude Desktop that software is the desktop extension, and members pick the ones they install unless administrators limit them. Organizations on the Team and Enterprise plans can therefore decide which extensions to allow. Their options are to hand out extensions built in-house, to hold members to a list, or to switch extensions off, and these options make up desktop extension management in Claude.